A school's business manager, Grace, keeps next year's budget in a SharePoint site that only three people can open. Teachers are about to link their work accounts to Claude, and she asks whether one of them could pull up the budget, or alter it, simply by asking.

Claude's Microsoft 365 connector uses delegated permissions, which means Claude acts on behalf of each individual user and can access only data that the user already has permission to view in Microsoft 365. A teacher who can't open the budget site can't reach it through Claude either. Permissions are also read-only by default. Claude can send, create, or update content only if write tools are enabled, which takes a Microsoft Entra administrator's consent to the updated permission set plus enabling the tools for the organization.